Fifteen wedding albums land in a photo studio's queue on Monday morning, and the studio's agent tries to kick off a separate bulk captioning job for every one. Some of the jobs never appear, and the developer suspects a dropped connection.

The likelier cause is a limit. These jobs are dynamic workflow runs in Claude Managed Agents (beta), which an agent starts for work that has many pieces, and by default no more than 10 runs can be open at the same time. A start attempted at that limit is refused by the server.

The refusal is visible on the primary thread's event stream as a `workflow_run.error` event with two telltale values: `error.type` is `max_workflow_runs_error`, and `workflow_run_id` is `null` because no run came into being. Matching on that error type lets the studio's interface report "too many jobs open" for the missing albums.